**Q: My Claude Code runners would restart faster if I kept the same disk mounted between runs. I assumed that's harmless. Is it?**

No, avoid it. In a Claude Code self-hosted environment (public beta, Team and Enterprise plans), a runner is the process that executes model-directed session code on your infrastructure, and its filesystem shouldn't carry over between runner restarts. There is one exception: the pre-warmed checkout setup, where reuse is deliberate. Even then, never share a filesystem across owners. The production pattern is a fresh container or VM for each runner process, destroyed when that process exits, so a persistent disk reused as a general speed-up works against the design.